**Q: I'm fairly new to building with Claude, and it bugs me that my agent starts from zero each time. What would I actually do in the "Agents that remember" workshop at Code with Claude, and what would I leave with?**

The workshop has two steps. First, participants wire persistent memory onto a Claude agent, meaning memory that lasts after a session is closed. Then they use Dreaming to batch-consolidate past transcripts into structured recall, so that the records of earlier sessions are processed together into an organized form the agent can recall.

According to the workshop's description, participants finish the 45 minutes with two things: an agent that remembers across sessions, and the knowledge of how to set up the same thing for their own agents.